At a craft brewery, an assistant built on the Claude API keeps the batch logs tidy. When Claude asks to open a log that was deleted last week, the developer's code catches the exception and sends back an empty string, which looks exactly like an empty file.

The text editor tool and the bash tool are both executed by the developer's own code, and both report failure the same way. The code answers Claude's `tool_use` block (its request to act) with a `tool_result` block carrying the matching `tool_use_id`, the error text in `content`, and `"is_error": true`:

```json
{
  "type": "tool_result",
  "tool_use_id": "...",
  "content": "File not found: logs/batch-41.txt",
  "is_error": true
}
```

The flag marks the call as failed and the text explains what went wrong, so Claude can recover. A failed shell command from the bash tool goes back in this same shape.